Indexing in Claude API citations uses two different bases. A citation is a pointer from one of Claude's claims to a location in a document, and its numbers are read as follows:

- PDF page number ranges are 1-indexed.
- Character index ranges for plain text documents are 0-indexed.
- Content block index ranges for custom content documents are 0-indexed.
- Document indices, which identify the cited document, are 0-indexed.

Page numbers are therefore the only kind that begins at 1.